An MCP tunnel is set up for one product. It gives Claude a path to a Model Context Protocol (MCP) server in your private network, from either Claude Platform or Claude Enterprise. To use the same server in both, you set up a tunnel for each and get access for each. That means requesting access to the research preview for Claude Platform and asking your Anthropic account team for Claude Enterprise.